**What should the payload contain when a repo moves from Claude's write list to its read-only list on a Bundle?**

Both lists, in a single request. A Claude Tag Bundle's write access list and read-only list can't overlap, so the repository leaves one and joins the other together. Starting from a write access list of `acme-labs/*`, `acme/api` and `acme/web`, with `acme/docs` read-only, this Anthropic Python SDK call makes `acme/api` read-only:

```python
client = anthropic.Anthropic()

result = client.beta.organization.claude_tag.bundles.repositories.update(
    "capp_011CZkZjLP1cWxj5EtMmdgbq",
    repositories=["acme-labs/*", "acme/web"],
    read_only_repositories=["acme/api", "acme/docs"],
)
```

Each list replaces the stored one, so include every entry you want to keep. If an `owner/*` entry covers the repository you're making read-only, also replace that entry with the repositories to keep. The Claude Tag API is in beta for Claude Enterprise organizations only.